A borderline rating, an employee's first review at their level and a recent change of role are all examples of why a rating might be raised for discussion in calibration. A case for promotion rests on evidence that the person is performing at the next level, and the compensation actions on offer are promotion, equity refresh, market adjustment and retention. These prompts come from the calibration prep template in `performance-review`, a skill of Anthropic's human-resources plugin in the anthropics/knowledge-work-plugins repository.